An architecture that provisions a separate custom Zoom MCP endpoint for every tenant does not match how Zoom runs these endpoints, since they are shared at the instance or cluster level. For that reason a design for AI-agent access to Zoom should leave out per-tenant MCP endpoint provisioning. The warning and its reason are given by the partner-built Zoom plugin in `anthropics/knowledge-work-plugins`, in the routing guardrails of its `zoom-general` skill.